**`ClientCredentialsOAuthProvider` (MCP Python SDK)**

`ClientCredentialsOAuthProvider`, imported from `mcp.client.auth.extensions.client_credentials`, authenticates a Model Context Protocol (MCP) client with a client secret. It is given `server_url`, a token `storage` object, `client_id`, `client_secret`, `scope`, and `issuer`, which pins the authorization server that provisioned the credentials. `InMemoryTokenStorage` is a class you write yourself. Real secrets belong in a secrets manager, never in source code.

```python
from mcp.client.auth.extensions.client_credentials import (
    ClientCredentialsOAuthProvider,
)
from mcp.shared.auth import OAuthClientInformationFull, OAuthToken


class InMemoryTokenStorage:
    def __init__(self) -> None:
        self.tokens: OAuthToken | None = None
        self.client_info: OAuthClientInformationFull | None = None

    async def get_tokens(self) -> OAuthToken | None:
        return self.tokens

    async def set_tokens(self, tokens: OAuthToken) -> None:
        self.tokens = tokens

    async def get_client_info(self) -> OAuthClientInformationFull | None:
        return self.client_info

    async def set_client_info(self, client_info: OAuthClientInformationFull) -> None:
        self.client_info = client_info


provider = ClientCredentialsOAuthProvider(
    server_url="https://mcp.example.com/mcp",
    storage=InMemoryTokenStorage(),
    client_id="my-service",
    client_secret="s3cr3t",
    scope="read write",
    issuer="https://auth.example.com",
)
```